`--log-file` names one of the places to find the line explaining why a Claude Code self-hosted runner failed to start; the others are the runner's stdout and stderr and your platform's container logs. Most log lines begin with a timestamp and `[self-hosted-runner]`. The log file won't hold an `error:` line, because the runner prints that line before it opens the file, so look for it in the terminal or the container logs. Self-hosted environments are in public beta on Team and Enterprise plans.